**I made `outcome_evaluation_start_id` a foreign key to my table of start events, since every grading end must have a start. Safe assumption in Claude Managed Agents?**

It breaks on early interrupts. In Managed Agents (beta), `span.outcome_evaluation_end` normally points back to its `span.outcome_evaluation_start` event through that field, with a value like `sevt_01def...`. But a `user.interrupt` during an active outcome emits an end event with `result: "interrupted"` even when the grader hadn't started evaluating. In that case the field holds an empty string, and no start event matches it.

Test for the empty string before any lookup or insert. In Python, with the event as a parsed JSON dict:

```python
start_id = event["outcome_evaluation_start_id"]
start_ref = start_id if start_id != "" else None
```

Make the column nullable so that those rows still save.